Customer-owned storage on Google Cloud Storage, part of Enterprise Frontier Safeguards (EFS, in beta), keeps a workspace's Sealed Safety Data in a bucket in your own cloud account. Your team can't read that data. The setup comes in three parts: first check your Google Cloud organization policies, then create and test the bucket, and finally use the Cloud Storage bucket in a workspace.